**Checking the collector endpoint and settings when Claude Code metrics are absent**

Missing Claude Code metrics call for a check of both the OTLP endpoint, meaning the address of the OpenTelemetry collector, and the shell's settings. Accessibility of the endpoint is tested on port 4317:

```bash
curl -v http://localhost:4317
```

For the settings, the expected values are 1 for `CLAUDE_CODE_ENABLE_TELEMETRY`, `otlp` for `OTEL_METRICS_EXPORTER`, and the collector endpoint for `OTEL_EXPORTER_OTLP_ENDPOINT`. Each can be printed with `echo`, as in `echo $OTEL_METRICS_EXPORTER`. Both checks appear in the troubleshooting guide of Anthropic's `claude-code-monitoring-guide` repository.